`srt-proxy`, Anthropic Sandbox Runtime's standalone HTTP proxy, writes protocol frames to the decider, a separate process that must allow each request before it is forwarded. The proxy limits how much of this output may sit unread. Once frames written to the decider but not yet read by it pass about 117 MiB, the proxy counts the decider as dead. A dead decider means that pending requests get 503 and the proxy exits.